A quality engineer at an automotive supplier finds a cracked casting and needs to know which lots of that part could still be used and which are already set aside. One lot arrived this week and is waiting for incoming checks.

At a plant on the Infor M3 ERP system, the Claude for Manufacturing plugin reads inspection status from the balance record, which `MMS060MI_List` returns by location and lot. The field is `BalanceIdStatus`, and the plugin's ERP connector file gives three values:

| `BalanceIdStatus` | Meaning |
|---|---|
| `1` | under inspection |
| `2` | approved |
| `3` | rejected |

Stock under inspection does not count as available stock. For the engineer's nonconformance, the plugin's NCR containment reads a lot with status `1` as already held, which covers the lot awaiting its checks.